`git push --no-verify` is the command that a contributor to the Claude Agent SDK for Python uses to skip the repository's pre-push hook temporarily. That hook is installed by `./scripts/initial-setup.sh` and normally runs lint checks, matching the CI workflow, before a push goes out. With the `--no-verify` flag, the push proceeds without those local lint checks.

```bash
git push --no-verify
```